**Making Claude Code aliases resolve the same way after an upgrade**

Developers who choose a model in Claude Code by a short alias like `opus` or `sonnet` depend on what that name points to. Each version has its own built-in mapping, which means an upgrade can send the same alias to a different model and report no error. An administrator planning upgrades for an LLM gateway deployment can fix the target of each alias. The tools for this are the `ANTHROPIC_DEFAULT_*_MODEL` variables, for instance `ANTHROPIC_DEFAULT_OPUS_MODEL`.